**We're happy on the 1.x Anthropic Python SDK and don't want a fresh install to pull in 2.x. How do I write the dependency?**

Give the `anthropic` package the specifier `>=1,<2`. In `requirements.txt` it looks like this:

```text
anthropic>=1,<2
```

The lower bound excludes 0.x and the upper bound excludes 2.x, so the project stays on the 1.x line of the `anthropic` Python SDK. The boundary matters because 1.x sends API version `2023-06-01`, while 2.x sends `2026-10-21`.

Confirm that a 1.x release is published before you commit, using `pip index versions anthropic`. If you can't reach the network, the same range is the one to use, but flag it as unverified. Version 1.x also requires Python 3.10 or newer.